**How to choose a minimum Ruby SDK version for Managed Agents memory**

Claude Managed Agents (CMA) memory features reached the Anthropic Ruby SDK in stages. To set a version floor for a project, list the features that it uses and take the highest version among them.

1. **Start with Memory itself.** The CMA Memory public beta arrived in 1.36.0 (2026-04-23). The `agent-memory-2026-07-22` beta header was added later, in 1.55.0 (2026-07-02).
2. **Check whether you create dreams.** Support for dreaming came in 1.56.0 (2026-07-16). That release also added support for MCP (Model Context Protocol) Tunnels and a session delta accumulator helper for `agent.message` previews. The MCP helpers are older and shipped in 1.41.0 (2026-05-13), next to support for the cache diagnostics beta.
3. **Decide where a dream's output goes.** The `output_behavior` option on dream creation selects between creating a new memory store and updating the input store in place. It was added in 1.62.0 (2026-08-13), so versions 1.56.0 through 1.61.0 supported dreaming without it.
4. **Account for self-hosting.** Self-hosted sandboxes in CMA, with sandbox helpers, were supported from 1.42.0 (2026-05-19). Self-hosted sandbox memory came three months afterwards in 1.65.0 (2026-08-19), together with Managed Agents web search config.

A project that sets `output_behavior` and runs no self-hosted sandbox has a floor of 1.62.0. Adding self-hosted sandbox memory raises the floor to 1.65.0.